"Building AI agents for startups" is an Anthropic article dated November 3, 2025, and filed under the Claude Platform product. Its central argument separates AI agents from traditional AI tools. Traditional tools, the article says, need constant human direction to turn information into action. Agents can manage business processes autonomously while people keep oversight, an arrangement called human-in-the-loop. Anthropic calls this shift transformative for resource-constrained startups.